After an update, Farid noticed that a line he was used to reading each morning had vanished from the Claude Code launch screen. It used to tell him that his shell commands would be confined, and the site reliability engineer wondered whether that protection had been switched off.

The missing line had a simple explanation. Claude Code 2.1.157, released May 29, 2026, removed the "bash commands will be sandboxed" startup banner. What the release took away was the message at launch. Sandbox status still showed in two places: in the output of the `/status` command, and at the moment a command was blocked.

To confirm his state, Farid typed this in a session and read the sandbox status there:

```
/status
```

From 2.1.157 on, the absence of the banner was not evidence about whether bash commands were sandboxed.